**What is the ONLYOFFICE Developer Tools plugin I keep seeing in the Claude marketplace? Is it for end users editing documents?**

It is aimed at developers. ONLYOFFICE Developer Tools is a plugin in the Claude marketplace that supplies agent skills for building integrations with ONLYOFFICE developer SDKs and tools. Its listing describes it in one line: "Agent skills for building integrations with ONLYOFFICE developer SDKs and tools." The skills address work such as embedding ONLYOFFICE Apps in a web app, integrating the Document Editor, writing plugins, and calling the Document Builder and Conversion APIs. To see which skills the plugin ships at present, check its README, which carries the current list.